The initiating-coverage skill in Anthropic's financial-services repository sets an execution order for its five equity research tasks. Task 1 (Company Research) and Task 2 (Financial Modeling) are independent and can be run in either order. Task 3 (Valuation Analysis) requires Task 2's output. The execution order lists Task 4 (Chart Generation) as requiring the outputs of Tasks 2 and 3, and Task 5 (Report Assembly) requires all previous task outputs. Tasks 3-5 have strict dependencies and must verify their inputs before proceeding.